Now and then a warehouse inventory bot crashes inside its stock-lookup function because the item code is missing, even though the tool's JSON Schema describes that field. The developer built the tool with `betaTool()` in the Claude TypeScript SDK and assumed that the tool runner (`client.beta.messages.toolRunner`, which loops over model turns and executes tools) would enforce the schema.

It does not. A `betaTool()` JSON-Schema tool is not validated at runtime, so the input has to be checked inside the tool's `run` function before it is used: confirm that each field is present and has the expected type.

The Zod helper behaves differently. For a tool defined with `betaZodTool`, the runner validates each input against the Zod schema first and never calls `run` on input that fails. The developer can either add checks to `run` or redefine the tool with `betaZodTool`.